**Mapping deployment read routes to permissions**

*Building a status page on Claude Models on Google Cloud (Anthropic managed). It shows all deployments, one deployment's details, and its run history. Which IAM permissions do those calls check?*

Two permissions cover the page. The overview call, `GET /v1/deployments`, is the sole route under `deployments.list`. Everything else falls to `deployments.get`:

```
GET /v1/deployments/{deployment_id}
GET /v1/deployment_runs
GET /v1/deployment_runs/{deployment_run_id}
```

Watch the middle one: although `GET /v1/deployment_runs` returns a collection, it needs `deployments.get` rather than the list permission. Each predefined role (`roles/claude.viewer`, `roles/claude.user` and `roles/claude.admin`) includes both permissions, so Viewer is enough for this page.